**`inference_geo` set versus unset over the life of a session**

`inference_geo`, a key of the `model` object in Claude Managed Agents, determines how stable a session's serving geography is. With a value such as `{"id": "claude-opus-5-6", "inference_geo": "us"}`, the geography is fixed from the start of the session to its end and cannot change midway. With no value, nothing is fixed: every model request uses the workspace's default inference geo as that default stands at the moment the request is served.